An engineer at a factory-sensor analytics firm is writing a reconciler over plain HTTP. It compares the desired Claude identity setup with the live one, record by record, and corrects differences. She needs the path and method for reading and changing one record at a time.

Claude Platform's Admin API addresses Workload Identity Federation (WIF) resources by ID. For a service account, the non-human identity a federated token acts as, the path is `/v1/organizations/service_accounts/{service_account_id}`. For a federation issuer, a registered OIDC identity provider, it is `/v1/organizations/federation_issuers/{issuer_id}`. On both paths, `GET` reads the resource and `POST` updates it.

Each request needs the API version header and an `org:admin` bearer token. One limit applies to issuers: an OAuth caller cannot update one that backs a rule whose `oauth_scope` is anything other than `workspace:developer` or `workspace:inference`.